Nadia leads platform engineering and has been posting reminders in chat asking developers to stick to two approved models in their terminal coding sessions. People forget, and some just leave the choice on Default.

The Claude Code CLI lets an admin handle this in managed settings. She sets `availableModels` to control which models users can pick, and she adds `enforceAvailableModels` so that the Default option is covered as well. Her company runs Claude Code on a cloud provider, where the managed settings arrive by file or OS policy, or through a Claude apps gateway, so she picks one of those delivery routes. One warning applies: this list sets what users can pick in Claude Code. Sessions on a cloud provider are governed by the provider's access policies, so any hard limit has to be set at the provider.